**Launching sooner and revising policies without heavy relabeling**

Two practical concerns shape the choice of a moderation system: the effort to get it running and the effort to alter it later. Under a traditional machine learning (ML) approach, the first calls for significant engineering work, ML expertise and infrastructure costs, while the second is a laborious, data-intensive job. An option that becomes operational significantly faster, costs much less and takes on policy changes without extensive relabeling of training data is Claude.